Rewriting a `system` prompt mid-conversation, changing the `tools` list, or altering an earlier message are all edits to the history that a Claude API request carries. Each one invalidates a `thinking` block that sits after the edited content. The feature behind this rule is called preserved thinking: a block holds only as long as the `system` prompt, `tools`, and messages preceding it are left exactly as they were.